`semrush-on-page-opportunities` is a skill shipped in the Semrush Skills - Automations.app plugin, which is listed in the Claude marketplace. It prioritizes ideas from the Semrush On Page SEO Checker. According to the listing, four criteria drive that prioritization: intent, user utility, competitor evidence and first-party performance.